**Audio helper and video helper compared (Zoom Video SDK for Linux)**

Feature helpers in the Zoom Video SDK for Linux are objects fetched from the `IZoomVideoSDK` singleton. The Zoom plugin's video-sdk skill states one rule for all of them: they control the local user's own streams and actions, and they do not control the streams of other users. The audio and video helpers both follow that rule, but receiving remote media works differently for each.

| | `IZoomVideoSDKAudioHelper` | `IZoomVideoSDKVideoHelper` |
|---|---|---|
| Controls | The local user's mic, speaker and mute state | The local user's camera |
| Start and stop | `startAudio()`, `stopAudio()` | `startVideo()`, `stopVideo()` |
| List devices | `getMicList()`, `getSpeakerList()` | `getCameraList()` |
| Choose a device | `selectMic(deviceID)`, `selectSpeaker(deviceID)` | `selectCamera(deviceID)` |
| Other controls | `muteAudio(true)`, `unmuteAudio()` | `rotateMyVideo()` with 0, 90, 180 or 270 |

For remote audio, the starting point is still the audio helper. An app calls `subscribe()` on it and implements the audio callbacks in `IZoomVideoSDKDelegate`. The matching call is `unSubscribe()`, spelled with a capital S.

```cpp
IZoomVideoSDKAudioHelper* audio = video_sdk_obj->getAudioHelper();
audio->subscribe();
audio->unSubscribe();
```

Remote video takes a separate route that goes through the other user's object. The app subscribes to that user's `GetVideoPipe()`, while the video helper stays responsible for the local camera.

```cpp
IZoomVideoSDKVideoHelper* video = video_sdk_obj->getVideoHelper();
video->startVideo();
video->rotateMyVideo(90);  // 0, 90, 180, 270
```

In both snippets, `video_sdk_obj` is the `IZoomVideoSDK*` singleton pointer.